**Which Python package handles which retrieval job**

Calling Claude, producing embeddings, reranking results, and running BM25 search are four separate jobs in a Contextual Retrieval system, and the Claude Cookbook guide on the topic (September 13, 2024) gives each one its own Python library. In that order they are `anthropic`, `voyageai`, `cohere`, and `elasticsearch`. The environment needs `VOYAGE_API_KEY`, `COHERE_API_KEY`, and `ANTHROPIC_API_KEY` defined. One command installs the four packages along with `pandas` and `numpy`:

```
%pip install --upgrade anthropic voyageai cohere elasticsearch pandas numpy
```